At an island ferry terminal, the ticket-hall kiosk is busy just before each sailing and silent for forty minutes afterwards. Whoever walks up first after a lull gets a noticeably slower answer about fares and bicycle spaces.

The cause is expiry. The Claude API prompt cache, which stores the kiosk's processed system prompt, has a TTL (time to live) of 5 minutes by default, and the quiet spells outlast it. For bursty traffic with idle gaps longer than the TTL, two options exist.

One is to schedule a re-warm just under the TTL: a `max_tokens: 0` request that writes the cache at the `cache_control` marker and bills no output tokens. The other is to switch to `ttl: "1h"` and re-warm less often. Neither would be needed if real requests came more often than every 5 minutes, because those keep the cache warm themselves.